**Worked example: inspecting one member's rows with the Anthropic Terraform provider**

Suppose an administrator wants to look at the monthly effective spend limit of a single member. The provider's `anthropic_beta_effective_spend_limits` data source accepts an optional `user_ids` list of tagged user IDs and an optional `period` list. In the configuration below, `user_...` stands for the member's real ID.

```hcl
data "anthropic_beta_effective_spend_limits" "member" {
  user_ids = ["user_..."]
  period   = ["monthly"]
}

output "row_sources" {
  value = data.anthropic_beta_effective_spend_limits.member.items[*].source
}
```

The output collects the read-only `source` block from every row in `items`. To interpret it, the administrator checks the seven variants (named nested objects) that the block defines: `organization`, `organization_service`, `rbac_group`, `seat_tier`, `usage_tier`, `user` and `workspace`. Changing `.source` to `.scope` in the expression would yield the row's `scope` block, which has those same seven variants.

Take the `user` variant first. Its only attribute is a read-only string, `user_id`, holding the tagged ID of the member the spend limit applies to. The path is `source.user.user_id`, and the counterpart in the other block is `scope.user.user_id`, with the same description.

Next consider `organization` or `usage_tier`. The administrator would find no identifier documented inside either one, since the schema lists no nested attributes for these two variants under `items.source` or under `items.scope`.

The provider is a public beta, and breaking changes may require this configuration to be updated.